"Why not just ask Claude to reread what it wrote?" Priya, a data engineer, has spent an afternoon building a migration script with Claude Code. She worries that an assumption made in the first hour, about how empty fields should be handled, has been carried through everything since without being questioned.

Adversarial review in Claude Code suits this worry. It is a built-in step in which Claude spins up a fresh subagent, a separate agent that examines the code or work product from a new perspective. The value comes from independence: an agent that was not involved in constructing the output is more likely to catch errors or dangerous assumptions.

Priya asks Claude Code to use a subagent to review the script against her requirements and report gaps. "More likely" is not a guarantee, so she treats the review as one check among several.